**The subagent code reviewer in Claude Code**

A subagent code reviewer looks over work done in Claude Code before it is committed. As a subagent, distinct from the main agent of the session, it gets a fresh pair of eyes on the codebase and doesn't carry the bias the main agent might have from that session. Run it after testing the changes yourself and finding the results satisfactory, and before making the commit.